Someone in your Claude Platform organization sends a request without choosing a workspace. Can you turn retention off for it? Not if the default workspace has your key. In an organization on legacy zero data retention (Legacy ZDR), retention in the default workspace can't be disabled, even for such requests, once a customer-managed encryption key (CMEK) has been attached to it.